The Prior Authorization Review Skill, named `prior-auth-review-skill`, lives in the `plugins/healthcare/skills/prior-auth` folder of Anthropic's GitHub repository anthropics/healthcare. It automates the payer's review of prior authorization (PA) requests. The skill processes clinical documentation, validates medical necessity against coverage policies and generates authorization decisions with supporting rationale. Its README describes these outputs as draft recommendations only. Appropriate professionals must review and confirm them, and the payer organization remains fully responsible for all final authorization decisions.